A newcomer working on one project in anthropics/anthropic-sdk-csharp, the official C# SDK for the Claude API, uses modern property keywords that compile fine elsewhere in the repository. Her netstandard2.0 build rejects them, and she can't see what the other packages do differently.

The answer in the repository's CLAUDE.md is a single file. Features such as `required`, `init` and `[NotNullWhen]` compile on netstandard2.0 through `Shims.cs`, found at `src/Anthropic/Shims.cs`. The other packages pick these features up by compile-linking that file, meaning they include it in their own compilation. A project that doesn't link `Shims.cs` doesn't have them, so she should check whether her project links it.